**No more copying outage notices by hand**

Dispatchers at a tow truck network check their mapping vendor's public health page and retype the result for Claude. A developer wants Claude to query the host itself.

Since the page needs no login, an allow domain entry fits. This is a rule on a Claude Tag Bundle that lets Claude's network requests reach named hosts. The Claude Tag API is in beta and serves Claude Enterprise organizations only. Using the Python SDK:

```python
client = anthropic.Anthropic()

domain = client.beta.organization.claude_tag.bundles.domains.create(
    "capp_011CZkZjLP1cWxj5EtMmdgbq",
    match={"hosts": ["status.example.com"]},
    action={"type": "allow"},
)

print(domain.id)
```

The first argument is the Bundle's `capp_` ID, and `domain.id` identifies the new entry. Hosts alone yield only `GET`, `HEAD`, and `OPTIONS` on port 443. If the environment, Claude's sandbox, already allowed the host, this narrower entry can take access away.